People starting out with Claude Cowork, the agent from Anthropic that takes on delegated knowledge work, need to learn which workflows, habits and plugins carry an idea through to a polished deliverable. Anthropic put together a practical getting-started resource on those three subjects and published it on June 5, 2026, under the title "The Claude Cowork product guide."